# Decision guide: user questions and action review in the Claude Desktop 3P built-in browser

Administrators of Claude Desktop on third-party (3P) weigh two safeguards in the built-in browser: the question that asks a user to approve a site, and the review of actions such as clicks, drags, and typing. Where **Auto mode** is available, its safety classifier performs that review and can block an action.

**Few interruptions are the priority.** From version 19.28495.1, Auto mode and bypass permissions mode let Claude use sites unasked, signed-in pages included, in tasks and in Code sessions on the device. Questions remain for Anthropic's listed financial sites, private-network sites (with some exceptions), and sites flagged by the site safety check, unless `builtinBrowserAllowedDomains` lists the flagged site under the `block` policy.

**Only some sites should open unasked.** Restrict which sites Claude can open.

**Every site needs a question.** Set `autoModeEnabled` to `false` and `disableBypassPermissionsMode` to `true`. The cost is that the classifier stops reviewing Claude's actions on a site.

**Bypass permissions mode shouldn't skip review.** Remove the mode by setting `disableBypassPermissionsMode` to `true`. In 20.24353.0 or later, it runs site actions with no review and no approval request in its place, even where Auto mode is off. Earlier versions stop reviewing when Claude Code's built-in safety check ends.

After that check ends, the organization's model provider reviews actions in **Manual**, **Accept edits**, and Auto mode, where Auto mode is available. An action without a review waits for approval or doesn't run. One exception applies: with `builtinBrowserDefaultDomainPolicy` at `block`, some Manual and Accept edits actions can run unreviewed on sites in `builtinBrowserAllowedDomains`.